**The shared voice profile in inbox-manager reply drafting**

The inbox-manager skill in Anthropic's Small Business plugin opens its reply-drafting reference by telling Claude to read the shared voice profile, a description of the owner's voice used across the plugin's skills, before drafting. Every draft goes out under the owner's name, and the reference says voice drift between skills is what owners notice fastest. When no profile exists, Claude is to write plainly in a neutral register and say the profile is missing. It is not to guess a personality, since a guessed voice produces the generic copy the owner is trying to escape.